**The `model` object in a Managed Agents update**

The `model` field (`Model` in C# and Go) moves a Claude Managed Agents (beta) agent to a new Claude model. Send it as an object that holds the new model's ID and each chosen setting:

* `effort`, the model's effort level
* `inference_geo`, a pin on where inference runs
* `speed`, set to `"fast"` to keep fast mode on a model that supports it

Any changes to the agent's prompt or to its advisor (the second model it consults) belong in the same update.

```python
model={
    "id": "claude-opus-5-6",
    "effort": "medium",
    "inference_geo": "us",
}
```